The Zoom plugin for Claude, in its meeting-sdk reference "Multiple Meetings and Multiple Instances", names three things to clarify when a person wants two Zoom meetings at once. One is the platform: Web, Windows/macOS, Android/iOS or Linux. Another is whether the person needs audio/video in both meetings concurrently, or only wants to monitor or view one while connected to another. The last is any compliance constraints, such as recording or transcription.